# Design note: how the MCP Inspector keeps load-test figures compact and honest

A load test in the MCP Inspector may last seconds or much longer, and its summary has to remain small and meaningful either way. Four design choices serve that aim.

**Exact first, histogram later.** The percentiles `p50`, `p90`, `p95`, `p99` and `p999` (the 99.9th) are taken by nearest rank. For each kind of latency, successful and failed, the first 10,000 values are stored exactly, which makes a short run's percentiles exact. Later values fold into a histogram whose percentiles fall within 1% of the exact value. Memory stays bounded however long the run lasts, and `min`, `max` and `mean` are exact in every case.

**A cap on message variety.** `errorMessages` tallies thrown messages by frequency, holding the first ten distinct ones and counting the rest under `(other)`. `toolErrorMessages` applies the same rule to results with `isError: true`, taking each result's first text block and trimming it to 200 characters.

**No catch-up traffic.** With `--load-rate`, starts follow an even `1/rate` grid, and a slot that arrives while all workers are busy is discarded. The server never sees a burst after a stall. The summary gains `plannedStarts`, `droppedSlots` and `achievedRate`, which exist only under that flag. Targets in the high hundreds per second and above are met only approximately.

**Time resolution on request.** Totals can average away a garbage-collection (GC) pause or a slow leak in mid-run. `--load-interval <sec>` adds an `intervals` array that buckets calls by completion time, one entry per interval, including the empty ones. An entry opens with `startMs` and `endMs` and then repeats the counts, rates, latencies and message tallies used for the totals.